# Design note: hook checks that depend on a local MCP server

A Claude Code hook can check tool calls by consulting a local (stdio) MCP server. That dependency matters once an administrator turns off **Allow local MCP servers** in the Enterprise Admin Console, which in Claude Code 2.1.335 or later stops local servers added by developers, projects, and plugins.

**Failure behavior.** While the server is down, the check is skipped. The outcome depends on the hook's `onFailure` value:

- With `onFailure` set to `block`, Claude Code refuses every call the hook matches.
- In any other case, calls go ahead without a prompt whenever the permission rules or permission mode allow them. Interactive terminal sessions begin in Auto mode by default unless **Allow Auto mode** is off.

**Chosen fix.** Put the server's command into `allowedMcpServers` in the JSON on the console's **Claude Code** page, so the server runs and the check survives.

**Cost of the fix.** As long as the JSON has an `allowedMcpServers` list, a developer's mod is unable to add tools.

**Delivering hooks from the console.** The same JSON can carry `hooks` and `statusLine`, with any value that `managed-settings.json` accepts. Because both run commands on the developer's machine, they take effect only on a computer that accepts the organization's commands, and they need Claude Code 2.1.336 or later. A computer whose managed settings name the organization in `forceLoginOrgUUID` accepts them.

**Related switches.** `allowManagedHooksOnly` and `disableAllHooks` apply when `true`. The same rule covers switches such as `disableWorkflows`, `disableBundledSkills`, `disableSkillShellExecution`, and `disableClaudeAiConnectors`.